**I assumed `callTool` in the MCP Kotlin SDK just gives me back a string. Where's the text?**

It isn't a string. `callTool` returns a `CallToolResult`, and its `content` property is a list of blocks that can be of different types. The Kotlin MCP client tutorial (protocol version 2025-11-25) filters that list down to `TextContent` before it reads `.text`:

```kotlin
result.content.filterIsInstance<TextContent>().joinToString("\n") { it.text }
```

That expression joins all text blocks with newlines, and the resulting string is what gets forwarded to Claude as the tool's output. Any non-text blocks are left out. The reason is that MCP blocks and Anthropic blocks have different shapes, so forwarding another kind of block requires converting it first.